The grant type `urn:ietf:params:oauth:grant-type:device_code` is what a device sends when it polls for a token in Zoom's Device Authorization Flow. Each poll is a POST to `https://zoom.us/oauth/token` with that grant type and the `device_code` received earlier, content type `application/x-www-form-urlencoded`, and an `Authorization: Basic` header containing `CLIENT_ID:CLIENT_SECRET` in base64. The partner-built Zoom plugin (anthropics/knowledge-work-plugins) writes the request as follows:

```javascript
const response = await axios.post(
  'https://zoom.us/oauth/token',
  qs.stringify({
    grant_type: 'urn:ietf:params:oauth:grant-type:device_code',
    device_code: device_code
  }),
  {
    headers: {
      'Authorization': `Basic ${Buffer.from(
        `${process.env.ZOOM_CLIENT_ID}:${process.env.ZOOM_CLIENT_SECRET}`
      ).toString('base64')}`,
      'Content-Type': 'application/x-www-form-urlencoded'
    }
  }
);
```